Borrowing a popular benchmark to compare Claude models or prompts does not guarantee that its expected answers are right, because meaningful label error is routine even in widely used sets. Bad labels limit the measurable accuracy regardless of what the model under test can do. Pulling a sample of ten cases and re-deriving their answers independently is the audit step that tests for this, known as the check that ground-truth labels are correct.